**Q: What information goes into Semgrep's AI features? I'm curious whether the model knows anything about my project.**

It does draw on project information. According to Anthropic's case study, Semgrep's AI features rely on a variety of prompt chains and evaluation loops, and these reference two kinds of input. The first kind is project-specific: dependencies, prior fixes and dataflow traces. The second kind is the set of inputs that come from Semgrep's non-AI analyses. Semgrep also uses these prompt chains as the ground for comparing models: its evaluation process looks at how different models perform on them, across security tasks that range from filtering false positives to generating accurate remediation guidance.